**Rebuilding the assistant turn by hand can fail the next request**

A tool loop sometimes reconstructs the model's previous turn before sending tool results, perhaps sorting its blocks or filtering out the ones that look blank. With Claude Opus 5.6 on the Messages API, that risks a 400 error on the follow-up call. Store the assistant message as received and resend it untouched, blank-looking blocks included. The blocks under protection are the `thinking` blocks, which are rejected if they come back edited, reordered or partly dropped.